**Telling connector failures apart in Claude for Government**

Where the error appears points to the cause when **Connect** in Claude Desktop reports "Connection to server failed. You can try again." for a Claude for Government connector. A sign-in provider's error page in the member's browser is what a redirect URI missing from the provider's registration produces. For an unreachable server address, or a callback port already taken by a different program, the explanation is written to a log belonging to the member, named `main.log`.